# Briefing for administrators: managed settings, sign-in and telemetry in Claude Code 2.1.243 and 2.1.246

Claude Code is Anthropic's agentic coding tool for the terminal. Two of its releases, 2.1.243 and 2.1.246, changed several things for organizations that configure it through managed settings, the settings an administrator applies for the organization.

**Cost figures.** Version 2.1.243 added a managed setting named `modelPricing`. With it, the organization's contracted per-model rates and discount multiplier replace list price in `/cost`, the status line and telemetry cost figures.

**Sign-in.** Organizations that don't allow API keys gained a way to sign in with 2.1.243. Under `/login` → Anthropic Console there is a keyless option, "Sign in with your Console account" (recommended), offered alongside creating an API key.

**Precedence.** A managed settings source can be present and still go unapplied because a higher-precedence managed source is active. Since 2.1.243, `/status` lists such sources, for example `managed-settings.json`, on a line titled `Skipped sources`.

**Consent prompts.** In 2.1.246, `claude install` and `claude update` stopped prompting mid-command when a managed-settings consent prompt is pending. They defer the prompt to the next interactive session.

**Plugin telemetry.** Release 2.1.246 also changed the OpenTelemetry plugin events for plugins synced from claude.ai, in two fields:

- `plugin_id_hash` now reflects the plugin's real marketplace.
- `enabled_via` is `admin-install` for plugins that an admin installed.